Step 5, "Compare", of the estate-and-tax-brief skill in Claude for Financial Advisors dispatches the comparison of accounts against the estate plan to a subagent, a helper agent that handles one task:

```
Agent(claude-for-financial-advisors:titling-compare)
run_in_background: false
```

It runs in the foreground so the result arrives inside the same turn. If the dispatch errors, is refused because the concurrent-subagent limit is reached, or has not come back by the time the turn would otherwise end, the skill tells Claude to run the comparison by hand and never end the turn with it outstanding.